Tomás, a data engineer, opens a new session in the Claude Desktop Code tab and finds the prompt box in the middle of the window. He wants Claude to experiment on a separate copy of his pipeline repository and isn't sure where to ask for one.

The setting is **Worktree**, which runs the session in its own Git worktree, an isolated copy of a project that is a Git repository. With the centered prompt box, he opens the **Runs on** menu and turns on **Worktree** at the bottom, before starting the session. If a saved local or SSH environment hides that menu, he sets **Worktree** as that environment's default instead.

When the session involves several folders, the steps differ. He selects **Branch** in the **Runs on** menu, selects the folder to isolate, and turns on **Worktree** at the bottom of that folder's branch list.